Joining or starting a meeting or webinar is the third of four stages in a Zoom Meeting SDK macOS app, and it uses credentials that suit the role. Two stages precede it: SDK initialization with event handler registration comes first, and authentication of the SDK session/token comes second. The last stage covers in-meeting events along with updates to network and media state. This sequence is the "Confirm Lifecycle Order" step of the Meeting SDK macOS 5-Minute Preflight Runbook in the Zoom plugin for Claude.